No field in the matter log is supposed to change without the user seeing it first. To that end, Claude is instructed to present the drafted history entry together with the YAML diff ahead of any write, and to put the question, "Here's what I'll append and update. Good to commit?" The preview and the ban on silent changes to the log are both part of the `/matter-update` skill, found in the litigation-legal plugin of Anthropic's anthropics/claude-for-legal GitHub repository.